A replacement tunnel should go online only after the proxy, cloudflared and MCP server logs covering the suspected compromise window have been inspected. That review closes a sequence that opens with stopping the stack, detaching the MCP servers behind it and archiving the tunnel. Anthropic support is contacted next, followed by provisioning the new tunnel and rotating OAuth tokens issued by affected servers. Together these steps form the breach response for Claude Platform MCP tunnels (research preview), used when a proxy host, TLS keys or tunnel token is believed compromised.